**Q: I don't have a campaign plan, I just know I need to post more. canva-creator is the skill for that, right?**

No. In Anthropic's small-business plugin, that request belongs to social-content-engine, the skill that owns the standing calendar and handles day-to-day posting with no brief, such as "I need to post more" or "what should we post." The canva-creator skill is the plugin's one-shot campaign executor: a finished brief goes in and a complete campaign comes out. It fits when you hand off an approved brief or point at one, with phrases like "run this brief," "execute the campaign," "turn this brief into posts," or "build the campaign from the plan we approved."